**Q: Our team files are at `\\server\share` on the Windows network. How do I point Claude Desktop at that path? We're on the third-party deployment.**

Map the share to a drive letter first. Claude Desktop on third-party (3P) doesn't support raw UNC paths such as `\\server\share`, but on Windows it does accept a mapped network drive, for example `Z:\`. Once the mapping exists, attach the drive through the folder picker as a workspace folder, which is a folder attached to a session so that the agent can read, create and modify files inside it.

One warning for tasks: don't attach a network folder that Windows keeps available offline through Offline Files, because a shell command that renames or saves a file there can delete it instead.